A personal skill can load in Claude Code while the hooks in its frontmatter never run, and the same can happen to a custom command or an agent. Loading depends on whether the item's own surface is locked, which is a separate matter from whether hooks are locked. This combination appears when an organization's managed settings list `"hooks"` in `strictPluginOnlyCustomization` and leave the item's own surface out of the array.